A man who makes hand-knit sweaters keeps getting the same messages: which colors are available, how a medium fits, whether an item is in stock. He suspects that other visitors to his Big Cartel shop leave without asking.

The skill `improve-big-cartel-product-pages` addresses the pages where those questions should be answered. It is one of the 10 skills in BigCartel Sales & CRO Skills - Automations.app, a Claude marketplace plugin. According to the listing, it improves Big Cartel product-page conversion for artists, makers and independent shops, a description that includes a one-person knitwear business. The skill covers six elements of a product page: photos, variants, sizing, price, stock and accurate product copy. His color questions fall under variants, the fit questions under sizing, and the availability questions under stock.